**Giving a team install-by-name access to a Claude Code plugin**

A team whose members can all clone the same repository, public or private, can install a Claude Code plugin by name and fetch new versions with a command. Access follows the repository: whoever can reach it can install. New versions do not arrive on their own, because automatic updates are off. To set this up, the author adds `.claude-plugin/marketplace.json`, a JSON catalog listing the plugin, to a git repository or other host. That arrangement is called running your own marketplace, and users start with:

```bash
claude plugin marketplace add <source>
claude plugin install <name>@<marketplace>
```